A business analyst has a rough idea for an app that handles equipment repair requests. He can explain it in a few ordinary sentences, and he would like to get a full design out of it without switching from his chat with Claude to a separate program. The Pega Blueprint connector, listed in the Claude marketplace, is meant for this. Pega Blueprint is an AI-powered application design tool, and the connector exposes its generation engine to Claude via MCP, the protocol through which Claude reaches the tool. The analyst writes his idea in plain language, and Claude calls Blueprint to turn it into what the listing calls a complete, build-ready application design. He does all of this without leaving the conversation.